**Q: I rely on the `Stop` hook in Claude Code to catch the end of every turn. That covers errors and interruptions too, right?**

Those endings have their own events. Claude Code has three hook events for the end of a turn, one for each way it can finish:

- `Stop` fires when Claude finishes responding.
- `StopFailure` fires when the turn ends because of an API error.
- `Interrupt` fires when an interrupt ends the main conversation's turn.

All three are per-turn events. If your handler needs to run however the turn concludes, for example to record that work has ended, register it on `StopFailure` and `Interrupt` in addition to `Stop`.